An aquarium's visitor chatbot, written in Python on Claude Platform on AWS, stores each reply in a database. The developer wants two extra columns holding the identifiers that support teams ask for, and needs a way to see the HTTP headers as well as the text.

Calling through `with_raw_response` on the `AnthropicAWS` client (in beta, from `anthropic[aws]`) returns an object that exposes both:

```python
from anthropic import AnthropicAWS

client = AnthropicAWS()

response = client.messages.with_raw_response.create(
    model="claude-opus-5-6",
    max_tokens=1024,
    messages=[{"role": "user", "content": "Hello!"}],
)

print(response.headers.get("x-amzn-requestid"))  # AWS request ID
print(response.headers.get("request-id"))  # Anthropic request ID

message = response.parse()
print(message.content)
```

The first header is the primary ID, indexed in AWS CloudTrail and meant for AWS tooling and AWS support. The second is for Anthropic support. `response.parse()` then produces the message, and `message.content` holds the reply from Claude Opus 5.6 for the chatbot to store.